**attachVideo and detachVideo (Zoom Video SDK for Web)**

`attachVideo(userId, quality, element?)` attaches a user's video to the DOM and returns `Promise<VideoPlayer>`. Its counterpart, `detachVideo(userId, element?)`, detaches the video and returns `Promise<VideoPlayer | VideoPlayer[]>`, so the result can be a single player or an array of players. Both are methods of `Stream`, the media object in the Zoom Video SDK for Web, and the `element` argument is optional in each.

```typescript
const player = await stream.attachVideo(userId, VideoQuality.Video_360P);
const detached = await stream.detachVideo(userId);
```